A prompt sent to Claude Opus 4.8 must reach 1,024 tokens to be cacheable. A 900-token prompt falls short, while a 1,100-token prompt clears the bar. The 1,024 figure is the minimum cacheable prompt length for prompt caching on Claude Opus 4.8. Claude Opus 4.7 sets a higher minimum, so a prompt that was too short to cache there is worth measuring against the new threshold after a migration.